Before a busy shift, the developer behind a warehouse's stock assistant wants to know whether she can push a settings edit without the pickers losing access. The assistant reaches internal MCP servers through a Claude Enterprise MCP tunnel on one Docker Compose host.

The no-gap method runs a second Compose project beside the first, and she can use it only if all four of these conditions hold:

* The tunnel is below its tunnel client limit.
* `docker-compose.yaml` has no service other than `setup`, `mcp-proxy`, and `tunnel-client`.
* The file has no `name`, `networks`, `ports`, `container_name`, or named volume.
* The MCP servers don't use the first project's Docker network.

Reading her file, she finds a `container_name` entry that a colleague added. One failed condition rules the method out, so with the file as it stands she deploys the change the standard way, with a gap.